`tool_use_id` is the field of a `tool_result` block that ties a tool's output to the call that requested it in the Claude Messages API. Its value repeats the `id` of the `tool_use` block being answered, so the two strings must match. Both blocks below carry `toolu_01T1x1fJ34qAmk2tNTrN7Up6`.

```json
{ "type": "tool_use", "id": "toolu_01T1x1fJ34qAmk2tNTrN7Up6", "name": "get_weather", "input": { "city": "San Francisco" } }
```

```json
{ "type": "tool_result", "tool_use_id": "toolu_01T1x1fJ34qAmk2tNTrN7Up6", "content": "Morning fog, then sun. High of 64°F, wind 15 mph." }
```